An `assertion` sent to `POST /v1/oauth/token` is the OIDC JWT from your identity provider, and Claude Platform's Workload Identity Federation limits both its size and its signature. It can be no larger than 16 KiB. Its signing algorithm must be asymmetric, from the RSA or ECDSA families: ES256, ES384, ES512, RS256, RS384, RS512, PS256, PS384 or PS512. Anthropic rejects the HMAC algorithms `HS256`, `HS384` and `HS512`, and also rejects `none`.